Key Metrics is the section of the data-context-extractor skill's generated skill template (Anthropic's data plugin, anthropics/knowledge-work-plugins) where each company metric is documented with five fields: a plain-English definition, the exact formula, the table and column it comes from, its time grain, and caveats. Further metrics repeat the same format.

```markdown
### [METRIC_1_NAME]
- **Definition**: [PLAIN_ENGLISH_EXPLANATION]
- **Formula**: `[EXACT_CALCULATION]`
- **Source**: `[TABLE_NAME].[COLUMN_NAME]`
- **Time grain**: [DAILY/WEEKLY/MONTHLY]
- **Caveats**: [EDGE_CASES_OR_GOTCHAS]
```